# Zoom Apps SDK or Meeting SDK: A Comparison

Two Zoom SDKs serve different arrangements, and the Zoom Apps SDK 5-Minute Preflight Runbook in the partner-built Zoom plugin (anthropics/knowledge-work-plugins) includes a guardrail for choosing between them.

| | Zoom Apps SDK | Meeting SDK |
|---|---|---|
| Use it when | The app runs inside Zoom client contexts | Zoom meeting UI is embedded into your own website or app |

One symptom suggests the choice has gone wrong. A developer who is debugging "missing Zoom Apps APIs" in a standalone browser page is, according to the runbook, likely in the wrong SDK or runtime.

Choosing the Zoom Apps SDK does not make every API callable everywhere. APIs should be called only when the current context and capability set support them, so the runbook directs developers to look at what initialization and capability negotiation returned. Its probe runs early in startup to keep the app from calling unavailable APIs. It imports `zoomSdk` from `@zoom/appssdk` and requests five capabilities:

```javascript
const config = await zoomSdk.config({
  capabilities: [
    'getSupportedJsApis',
    'getRunningContext',
    'authorize',
    'openUrl',
    'shareApp',
  ],
});
```

Afterwards the probe logs `config.runningContext` and `config.supportedApis`, and it prints a warning when `authorize` is missing from the supported APIs.

An app on the Zoom Apps SDK can then be held to the runbook's three quick probes. It should load in the Zoom client without a blank panel, its SDK init should succeed and return the capabilities that were expected, and its OAuth flow should finish so that API calls work under the scopes that were granted.